**How to set opening spend caps before a Claude Enterprise rollout**

1. **Define consumption tiers by role type.** The Claude Enterprise consumption guide recommends three tiers, light, standard and power, defined before rollout so that caps are assigned and adjusted consistently. Consider which surfaces a role uses: chat is lighter, while Claude Code and Cowork consume more per session.

2. **Put a number on each tier.** Draw it from your own usage history, or from your account team's sizing guidance if you have it. Two things bound the figure: the organization ceiling (the monthly total, held by your budget owner) and the surfaces each group actually gets. Write down the date you set the number, and treat it as an opening figure to adjust against real usage, not as a target.

3. **Check the seat default limit.** Found under Spending defaults, this is the limit a member receives before any group cap or per-member override is set.

4. **Agree the escalation split now.** Don't wait until the first increase request lands. Name the Owner who approves routine requests, and settle the approval range with the budget owner up front. Any change that would move a group cap or the ceiling belongs to the budget owner, and you bring the usage story along with the ask. That members know this loop exists matters more than the exact split.

5. **Enter the caps.** The ceiling, the group caps (per-member limits inherited by everyone in a group) and any overrides are set in your organization settings. You can change them freely later, and each change applies from that point on.